**Q: I set `CLAUDE_CODE_FORK_SUBAGENT=0` and run chains of nested subagents with `claude -p`. How long will Claude Code wait for them?**

Ten minutes for the whole chain, unless you raise the limit. Claude Code 2.1.328 (November 19, 2026) made two related changes that apply when `CLAUDE_CODE_FORK_SUBAGENT=0` is set.

First, subagents in `claude -p`, the Agent SDK, desktop and VS Code were changed to wait for their own subagents by default. Second, `claude -p` began counting a background subagent and those it waits for against one 10-minute wait, so they share that time.

For longer chains, raise `CLAUDE_CODE_PRINT_BG_WAIT_CEILING_MS`. The shared wait was described for `claude -p` specifically, while the waiting default spans all four surfaces.